**Why a refused mod shows up on stderr**

Non-interactive Claude Code runs have no transcript, so a `claude -p` run uses stderr to announce that Claude Code refused a mod's hooks module. You can spot the line by its shape: the mod's name comes first, and the message is `hooks module not loaded`. To learn why the refusal happened, read what comes after `not loaded:` on that line, since those words identify the specific reason.